While writing onboarding notes for a crossword-clue generator, a developer wants one accurate sentence about where the prompts and generated clues end up. The app calls Claude through Claude Platform on AWS and uses two workspaces, one made in August 2026 and one made in October 2026.

One sentence can't cover both. On Claude Platform on AWS, Anthropic processes and stores customer content, such as prompts and outputs, on AWS infrastructure. The exception depends on when the workspace was created: for workspaces created before September 18, 2026, 00:00 UTC, Anthropic might process and store that content outside AWS.

The October workspace therefore falls under the AWS-infrastructure statement, while content in the August workspace might be handled outside AWS. In both cases Anthropic is the party doing the processing, and its data use policies describe how content and metadata are processed and stored.